**Moving a bucket registration to Claude Platform on AWS**

A request that registers a bucket as External Storage (beta) through the direct Claude API keeps several parts when it is sent through Claude Platform on AWS. The path `/v1/organizations/external_storage`, the JSON body and these two headers carry over unchanged:

```
anthropic-version: 2026-10-21
anthropic-beta: efs-2026-10-01
```

The Bearer API key gives way to AWS SigV4 signing, and the host is no longer `api.anthropic.com`. The URL to call becomes:

```
https://aws-external-anthropic.$AWS_REGION.api.aws/v1/organizations/external_storage
```